LegalZoom's connector for Claude does three things within one workflow, according to its Claude marketplace listing. It provides real-time scans of legal documents to identify critical risks and important clauses. It advises on when to engage an attorney. It also lets users share notes in advance. The listing stresses that the scan, the advice and the note sharing happen "all within one workflow."